**Comparison: team-specific customization and pre-built plugins in Anthropic's legal guide**

Anthropic's deployment guide for the legal industry, announced in the article "Deploying Claude across the legal industry" on May 15, 2026, lists two related items about fitting Claude to legal work. One concerns tailoring Claude to a particular team, and the other concerns plugins already built for practice areas.

| | Customization to a team | Pre-built practice-area plugins |
|---|---|---|
| What the guide presents | Connectors, skills, subagents, and plugins | 12 plugins |
| What they are oriented to | A law firm's or in-house team's playbooks, precedent, and house style | Commercial, Corporate, Employment, Privacy, Product, Regulatory, AI Governance, IP, and Litigation work |

Plugins appear in both columns. They are one of the four kinds of component that the guide describes for customizing Claude, alongside connectors, skills, and subagents, and they are also offered pre-built for practice areas. The guide counts 12 pre-built plugins across nine named areas of work.

A third organizing scheme in the guide is easy to confuse with the plugin list. Use cases for Claude are arranged under four headings: in-house departments, transactional practice, litigation and disputes, and compliance and regulatory work. The nine practice areas describe the span of the pre-built plugins, while the four headings sort the examples of how legal teams put Claude to use.